Net property, plant and equipment (PP&E) is obtained by subtracting accumulated depreciation from gross PP&E, so both components have to be rolled forward each period. Ending gross PP&E is the beginning gross balance plus CapEx, meaning capital expenditure. Ending accumulated depreciation is the beginning accumulated balance plus the period's depreciation expense. This construction is the D&A schedule given in `formulas.md`, the formula reference of the 3-statement-model skill in the model-builder plugin that Anthropic publishes in anthropics/financial-services.